Teams that want agents in Claude Managed Agents or the Messages API to reach Model Context Protocol (MCP) servers inside a private network have a supported route in both products. Management falls to organization admins, who work from the Claude Console. As announced at Code w/ Claude London 2026, the route was a research preview with access by request, under the name MCP tunnels.